`bio` is the value in `stop_details.category` when Claude Opus 5.6 refuses a biology research request. Compared with earlier models, Claude Opus 5.6 might decline some biology requests that Claude Opus 5.5 answers, and it can decline more biology requests than Claude Sonnet 5.5. If `bio` refusals affect an organization's life sciences work on the Claude API, that organization can apply to the Life Sciences Verification Program. Teams working in biology research should plan for these safeguard refusals when they migrate.